The `max_tokens` parameter limits one Claude API request at a time, so it puts no cap on a tool-use turn with thinking that spans several requests. A turn here means everything from the user's input to Claude's full response, including each tool call and each returned result. If an agent makes six requests before it answers, `max_tokens` is applied six separate times and the total for the turn stays unbounded by it. To give Claude a target for the entire turn, a developer uses a task budget.